If a conversation with Claude began before an admin connected Asana, naming the service is how to bring it in: ask Claude in that existing thread to use Asana. Starting a fresh thread needs no such request, because it picks up the connector automatically. This difference between existing and new threads applies to Claude Tag's Asana connector in channels where it is on.